Mobile developers at a travel company ask Ingrid, their administrator, for the speedier option during their coding sessions. They have looked for a way to switch it on and assume they need to change something themselves.

The company uses Claude Desktop on third-party (3P), where the administrator's configuration builds the model picker. Setting `supportsFastMode: true` on an entry of `inferenceModels`, the key that lists the picker's models, lets users turn on fast mode for that model in Code sessions. Ingrid writes the entry as an object, with the exact model ID her provider expects in `name`:

```json
{
  "inferenceModels": [
    { "name": "<model ID>", "supportsFastMode": true }
  ]
}
```

The field is optional and belongs to a single entry, so she adds it to each model for which she wants to offer fast mode in Code sessions.